**Framing a message**

Rafael, a data analyst, wants one reminder in his Claude Code mod to stand apart from the rest. He has been drawing a frame out of dashes and pipes, and it never matches the width of the pane, the sidebar or framed region where the mod draws.

`Box`, the mod element that arranges other elements, can draw a border itself. `borderStyle: 'round'` gives it rounded corners, and the example pairs it with `paddingX: 1`. Inside a column `Box` in a pane, the border stretches across the pane's full width, however short the text is:

```javascript
Box({
  flexDirection: 'column',
  children: [
    Box({
      borderStyle: 'round',
      paddingX: 1,
      children: [Text({ children: ['text'] })],
    }),
  ],
})
```

This JavaScript replaces his hand-drawn frame with a rounded border around one line.